A furniture retailer deploys the same room-design assistant twice, once on Claude Platform on AWS and once on Claude Models on Google Cloud (Anthropic managed). The developer wants a single model choice whose long design chats can be condensed automatically in both places.

Compaction handles the condensing by summarizing older context, and both platforms support it in beta through the Messages API and Managed Agents. The models they share are Claude Fable 5.2, 5.1 and 5; Claude Opus 5.6, 5.5, 5, 4.8, 4.7 and 4.6; Claude Sonnet 5.6, 5.5, 5 and 4.6; and Claude Haiku 5.5. Claude Haiku 4.5 joins that set for Managed Agents only.

Claude Sonnet 5.6, for example, fits both deployments. Messages API requests need the `compact-2026-01-12` header and a `compact_20260112` edit in `context_management.edits`, while Managed Agents has compaction always on.